Work items that no worker has claimed yet make up the backlog of a self-hosted Claude Managed Agents environment (beta). An autoscaler can adjust the number of workers from that count, and an alerting rule can watch it for growth. The work queue statistics report the count in the field `depth`, which C# and Go code reads as `Depth`.